An engineer at a logistics company has API access to Anthropic's quicker output option and needs to know which values her request must carry to use it with Claude Opus 4.7.

The option is fast mode, a research preview that generates output much faster at premium pricing. According to Anthropic's May 12, 2026 changelog entry, a request on Claude Opus 4.7 needs three things. It sets the speed to fast and names the model:

```
speed: "fast"
model: "claude-opus-4-7"
```

It also sends this header:

```
fast-mode-2026-02-01
```

The `speed` setting asks for fast mode, `model` selects Claude Opus 4.7, and the `fast-mode-2026-02-01` header goes along with both. When that entry was published, fast mode was labeled Beta and access was by waitlist.